**What can be looked up about private businesses?**

A sales manager at a logistics supplier is building a prospect list. He needs to find privately owned companies, see how large they are financially, and identify someone to call. Before adding anything to Claude, he wants to know whether one plugin covers all three needs.

The PrivCo Data plugin, listed in the Claude marketplace, comes with 17 MCP tools, which are tools Claude can call to query PrivCo's private-company intelligence. Its listing groups their coverage this way:

- Search across four subjects: companies, people, funding and deals
- Profiles
- Financials
- Contacts

His three needs line up with that list. Company search addresses finding the prospects, financials address their size, and people search and contacts address whom to approach. Funding and deal search are also among the 17 tools if he later wants that view.